**I want one alert per cause of a denied tool call. How many causes are there?**

Three show up on Claude Managed Agents (beta) tool-use events whose `evaluated_permission` is `"deny"`. The `evaluation` object separates them:

- `{"type": "auto", "evaluated_permission": {"type": "deny", "reason_code": "high_risk"}}`: under the `auto` policy, the server judged the call high-risk.
- `{"type": "auto", "evaluated_permission": {"type": "deny", "reason_code": "indeterminate"}}`: under `auto`, the server denied the call without a determination, for example when the organization is out of credits or at a spend limit.
- No `evaluation` field: the agent named a tool that is not enabled in the session, so the server denied the call without evaluating any policy.

The first points at the call, the second can point at your account, and the third points at the session's tool setup. Add a fallback branch for a `reason_code` you don't recognize.